**Can I feed cited_text from a Claude PDF citation straight into a text search on the page, or does it need cleanup first?**

Clean it first. The `cited_text` field of a Claude API citation holds the passage quoted from the PDF, and it can contain more than the visible words. In the output of the Claude Cookbook's Citations notebook, it includes trailing spaces and `\r\n` line breaks. Before searching with PyMuPDF, the notebook's Python code removes `\u0002` characters and trims the surrounding whitespace:

```python
text_to_find = citation.cited_text.replace("\u0002", "")
text_instances = page.search_for(text_to_find.strip())
```

Here `page` is the PyMuPDF page object for the cited page. Keep in mind that `.strip()` affects only the ends of the string, so line breaks in the middle of a quote stay in place.